**Which credential is your attach script using?**

A key or token from the wrong organization has lasting effects when you attach a customer-owned Amazon S3 bucket for Enterprise Frontier Safeguards (EFS), which is in beta. Verify that the credential belongs to the organization whose workspaces need the bucket, and in the Claude Console verify which organization you're in before selecting it. The reason is the tie to an organization, which you should regard as permanent. The earliest successful Admin API attach ties the bucket plus its name, KMS key, and IAM roles, and a Console selection ties the bucket too.